**403 `Missing required scopes. Got: {scopes} Needed: {scopes}`**

This error message comes back from the Admin API's `GET /v1/organizations/academy/enrollments` when the key lacks `read:academy`, the scope required for reading Claude Academy enrollments (members' records in Claude Academy courses). The HTTP status is 403. The solution is to create a key that has `read:academy` and use it for the request. The key must also be an Enterprise Admin API key, since other kinds of key get a 401 from the same endpoint.